**Q: Does my tool dispatcher need a special stop reason or event type to notice that Claude wants to wait? I'm adding async tools to a Messages API agent.**

No. With async tools, your application answers a slow call with `status: "running"` and sends the real result later. The wait tool (`wait_20261101`, declared in `tools`) lets Claude pause in the meantime, and Claude calls it like any tool that your application runs. The response has `stop_reason: "tool_use"` and a block named `wait`:

```json
{ "type": "tool_use", "id": "toolu_02", "name": "wait", "input": { "timeout_seconds": 120 } }
```

Add a branch for that name to your dispatcher, because your application has to answer the call. Once the tool is declared, the call can appear in any response, even when nothing is running.